**Can a background worker redeem the Claude sign-in code later? And can it retry with the same code after a success?**

*Our job queue sometimes lags by ten minutes.*

Neither works. The `code` parameter that `auth.claude.com` adds to your redirect URI in Sign in with Claude (a Beta Service) can be used once and expires after 5 minutes. A ten-minute queue delay outlasts it, and a code that was already exchanged is spent. Do the exchange straight away: check `state`, then `iss`, then `error`, and if all pass and a `code` is present, send it with the PKCE code verifier and your client authentication to `https://auth.claude.com/v1/oauth/token` to get the ID token. Doing that inside the callback handler keeps you within the window.